`supplier: azure` needs two preparations before a self-hosted Claude Managed Agents server depends on it for a model gateway that checks Microsoft Entra ID tokens. Tokens are issued to the server's own Azure identity, which is set up as for Entra ID under Microsoft Foundry. If the gateway's app registration requires an app role, assign it to that identity before starting the server, because a later assignment counts only once the server gets another token. Also run a turn through the gateway under the identity that your servers will use.